**Background Checks (Red Team Access and Specialized Access)**

Background Checks is the vetting requirement for Red Team Access and Specialized Access in Anthropic's Cyber Verification Program. Every Approved User, meaning each person approved to work under the grant, contractors included, must have passed an identity check and, where lawful, a criminal-history check. Where local law restricts criminal checks, identity, right-to-work, or employment verification is accepted. Government vetting or a clearance satisfies the requirement. For government entities, so does a FISMA Authority to Operate with an annual independent Inspector General assessment against NIST SP 800-53, or an equivalent national scheme.